The Safety Cases API on Claude Platform on AWS (beta) authenticates callers by their AWS credentials and authorizes them through IAM. Once the Compliance API is on, the calling IAM principal must be allowed two groups of actions: the IAM actions for Safety Cases, and the two AWS STS actions that every caller needs. Because the Safety Case actions apply to every workspace, grant them to few principals.